An HTTP 429 from the Claude Messages API (`POST /v1/messages`, beta) does not by itself tell a client which error occurred, because several error codes share that status. The response body separates them in the field `error.details.error_code`. Three of the values that can appear there with a 429 are `schema_compilation_rate_limit_exceeded`, `enforced_spend_limit_reached` and `ramp_limit_exceeded`. For streaming requests, expect the status only if the rejection happens before streaming begins. The endpoint can return the general HTTP errors as well.